**Does Claude Platform have anything for eDiscovery or DLP on agent activity, as opposed to ordinary chats?**

Yes, the session endpoints of the Compliance API cover this. They list the sessions that your users run in Claude apps and agents, such as Cowork, Claude Code, Claude for Microsoft 365, and Claude Tag, and they return the transcript of each one to compliance reviewers. They support eDiscovery (electronic discovery) exports and data loss prevention (DLP) enforcement. Access is limited to Claude Enterprise organizations. Check product maturity as well: coverage is stable for Cowork, Claude Code, and Claude for Microsoft 365 sessions and in beta for the other products, including Claude Tag.